**Q: Before sending a huge prompt, my code should check whether the chosen Claude model can accept it. Must the limit be a constant in my source?**

No constant is needed. The Models API on Claude Platform reports this at runtime, and it does so for every available model. Three parts of its response matter here:

- `max_input_tokens`
- `max_tokens`
- a `capabilities` object

The first two are the model's token limits, and `capabilities` describes which capabilities the model supports. Your pre-flight check can compare the prompt size with `max_input_tokens`, and the same lookup can confirm through `capabilities` that the model supports what the request relies on. Reading the values from the API means the check follows whichever model is selected.